**"Client application is not authorized for this resource." I've checked our Entra app registration three times. What did I misconfigure?**

This message points to a pending step on Anthropic's side. During setup of the remote Microsoft 365 connector, the Anthropic-hosted connector for Claude Desktop on 3P, the error `Client application is not authorized for this resource` means Anthropic's allowlist has not been updated yet. The fix is to wait for confirmation that the update is done.

It differs from the sign-in errors you can fix yourself. `AADSTS50011` means a redirect URI mismatch, `AADSTS50194` means the Tenant ID is absent from the configuration, and `AADSTS65001` means admin consent is incomplete. The allowlist error depends on Anthropic's update.